**Update the Claude Code binary that sent the request**

The VS Code extension bundles its own Claude Code binary, which is refreshed by updating the extension. For the Claude desktop app, the app itself gets updated. A Claude Code that you installed yourself is updated with `claude update`. The distinction matters because the API looks at the version reported by whichever binary sent the request, so that one must be brought up to date and a new session started afterward. Self-hosted environments are an exception to these update methods. The 400 error that prompts all this carries the code `claude_code_version_too_old`.